Can upgrading to a new minor version break a Rust program that calls the Claude API? With Anthropic's library it can, as long as the version number is below 1.0. Breaking changes are allowed in those minor releases, so a developer who updates the dependency should be ready to adjust calling code. The reason is that the Anthropic Rust SDK is still in beta.